Suppose an IAM role on Claude Platform on AWS must call models and also work fully with Claude Managed Agents: agents, sessions, environments, vaults, memory stores, webhooks, and self-hosted environment work. `AnthropicInferenceAccess` falls short, since it has no Managed Agents write actions. The managed policy to attach is `AnthropicLimitedAccess`, which starts from everything the inference policy allows, adds the complete set of Managed Agents actions, and permits `AssumeConsole` (Claude Console access) under a condition.